Amir teaches an evening programming class and is building a helper that summarizes student submissions. He types "Write a one sentence description of the code in the ./main.py file" and wonders how Claude could answer when the code isn't in the prompt.

Claude's Text Editor Tool makes this work through a short exchange. With version `text_editor_20250728` on a Claude 4 or later model, Claude first sends a tool use request, a structured message asking for an operation:

```json
{"command": "view", "path": "./main.py"}
```

Amir's server does the reading. His implementation opens the file and returns the contents as a tool result. Claude then replies in text, based on the code it read. If `main.py` holds a `hello` function that prints "hi there", the answer says that the code prints a greeting.